A karaoke app uses the Claude API to write song introductions, and its developer, an Organization Admin, wants one workspace's data encrypted under the company's own AWS KMS key. He selects the workspace and hunts for a box to paste the key ARN into.

On Claude Platform, customer-managed encryption keys (CMEK) are set up in two stages, and the ARN belongs to the first. In the Claude Console, open **Encryption keys** on the Data retention page at the organization level, add the key there and verify it. In the second stage, select the workspace from the dropdown menu at the top of the same page and choose the key under **Encryption key**.

The second stage is permanent. The workspace's key can't be removed or replaced, and Anthropic can't recover the protected data if the key is deleted.